**Q: A colleague told me Anthropic claims new hires can get up to speed on a codebase in a day or two using agents. True?**

Your colleague has it right. Anthropic's article on the key benefits of agentic coding, the use of autonomous AI agents like Claude Code, claims that onboarding drops from weeks to one or two days. The mechanism it gives is that someone new to a codebase can ask the agent to explain the system architecture, trace how features are implemented, or clarify design patterns, all without interrupting senior team members. The article goes on to say that the traditional bottleneck, where only a few senior engineers understand critical systems, disappears, so teams can assign work across broader areas of the codebase.